**Q: Someone told me about 20% of the crowd at Anthropic's small business workshops were themselves teaching other businesses. True?**

That's about right. Roughly one in five attendees of the Claude SMB Tour was already a consultant or educator teaching other small businesses, according to Lina Ochman, Anthropic's Head of U.S. SMB, in her September 2026 article "What 1,000 small business owners taught us about AI." She added that several owners had become consultants or educators since the tour. The figure supports one of her lessons from the workshops, which drew more than 1,000 owners and operators: small business owners want to learn from their peers.